For her crossword-clue generator, a developer once built a shortcut that saved every prompt to disk so repeats were easy to spot. She assumes that the Claude API's way of reusing prompts keeps similar files.

Prompt caching works differently. What it keeps are KV (key-value) cache representations and cryptographic hashes of the cached content, held in memory only and never stored at rest. An entry lives for a minimum of 5 minutes (standard) or 1 hour (extended) and is then deleted promptly, though not immediately.

Both automatic caching and explicit breakpoints are eligible for ZDR (zero data retention), with restrictions applying to Covered Models. Anthropic does not store the raw text of prompts or Claude's responses, with these exceptions: when a model's own data retention requirements apply, or where storage is needed to comply with law or combat misuse.